**Allow local MCP servers** is an Enterprise Admin Console setting that covers MCP servers running on a developer's own computer. When it's off, developers signed in to the organization may see `Your organization blocks MCP servers that run on this computer` in Claude Code, or `limited by your admin` in `/mcp`. The `claude mcp add` command also refuses a local server, with the message `not allowed by enterprise policy`.